"The local-sessions index is temporarily unavailable. Try again shortly." is a 503 body with type `overloaded_error` that the Compliance API local session endpoints can return. Local sessions are those that run on users' machines. The message signals that session listings are briefly out of reach because of load or a backend condition, and the problem is transient. The correct response is a retry with exponential backoff using the same `page` cursor, since the request that failed delivered no data.